**Q: I'm new to this and haven't hooked up any payroll service yet. What will the tax line say on the payroll sheet from Anthropic's Small Business plugin?**

With no payroll provider connected, the employer taxes line on the payroll-prep skill's run sheet reads "not available — no payroll provider connected", and the total is labeled gross wages only. The skill does not fill the gap with an estimate. According to the skill, Gusto and QuickBooks Payroll both supply the employer tax figure, so with either one connected the number can appear on the sheet. In that case the sheet should name whichever of the two providers the figure came from.